Some tasks given to Claude call for the kind of in-depth thinking that a person would have to work through, and that need decides whether a certain prompting technique fits. Using it makes the output longer, which may affect latency, so the two factors are weighed against each other. The technique is chain of thought prompting, abbreviated CoT, as described in evaluation answers from the Claude Cookbook guide "Retrieval augmented generation", published July 2, 2024.